**Claude apps gateway log changes (Claude Code 2.1.318)**

The Claude apps gateway's logging changed in Claude Code 2.1.318. A new warning is logged when the Google access token from a federation credentials file, of the `external_account` kind, is about to expire. The log hints about `listen.trusted_proxies` were also improved: they now advise listing only a proxy that itself adds the connecting address to the `X-Forwarded-For` header.